**Q: What goes in the URL placeholder when activating External Storage on the Claude API? Bucket name?**

It takes the External Storage ID, not the plain bucket name. The beta Activate External Storage method has a single path parameter, `external_storage_id`, which is a string:

```
POST /v1/organizations/external_storage/{external_storage_id}/activate
```

Normally that ID begins with `estrg_`, as in `estrg_01SDCCSbTxrXDpWc1phhtcfK`. One case differs. If you reach the API through Claude Platform on AWS and the storage's `provider_config.type` is `aws`, the ID is the bucket's ARN, written `arn:<partition>:s3:::<bucket_name>`, with `<partition>` being the partition of the bucket's region. Pass that ARN as `external_storage_id`.